# Choosing how to move a Claude Team organization to Enterprise

An organization on the Claude Team plan that wants the Enterprise plan faces two decisions.

**Keep the organization or create a new one?** Anthropic recommends keeping the existing Team organization and upgrading it. That route retains all chat history and conversations, projects and shared content, user memberships and roles, and some of the Team settings. A brand new Enterprise organization has to be set up entirely from scratch.

**Self-serve or sales-assisted?** The two upgrade paths differ in steps and timing.

| | Self-serve | Sales-assisted |
|---|---|---|
| Who handles it | The organization itself | The Anthropic sales team, for organizations working with an account executive on an invoiced or contracted agreement |
| First move | Click "Get Enterprise plan" at claude.ai/upgrade | Agree on a go-live time with the account executive before the contract is countersigned |
| Main caution | The migration is not reversible | Activation may not complete until later on the start date |

In the self-serve flow, you choose "Upgrade an existing organization," select the Team organization, and add seats for all team members, with a minimum of 20 seats for Enterprise. You then set a per-user spend limit and a starting usage balance for the whole team, check the payment information, review the order summary and click "Confirm upgrade." Because this change can't be undone, confirm that Enterprise fits your organization before you begin.

On the sales-assisted path, the organization is provisioned on its contracted start date once the agreement is countersigned. Since activation can run late into that day, schedule the internal rollout for the next business morning to avoid a mid-workday disruption.